The dashboard of an insurance-claim intake agent shows an average cost per log row, and the number looks reassuringly small. Each row, however, is one call to the Claude API, and finishing a single claim involves a loop of calls: reading the form, asking follow-ups, drafting the summary.

A cost baseline built from logged `usage` objects (the token counts an application records from its calls) is rolled up per task, not per request. Here the task is a completed claim. The developer groups every logged `usage` object belonging to one claim, prices regular input, cache writes, cache reads and output at their separate rates, and totals them for that claim.

The reason is that Claude API spend is optimized as cost per completed task. A pricier model that finishes in fewer turns can be cheaper overall, and a failed attempt still bills its tokens plus the retry.